**Q: I'm already posting messages as a user through Zoom's Team Chat API. Am I right that I can't attach Approve and Reject buttons to those?**

That's correct. The Zoom plugin's team-chat API Selection Guide (anthropics/knowledge-work-plugins repository) states that only the Zoom Chatbot API supports interactive components such as buttons, forms and dropdowns, and it calls "Team Chat API can send buttons" a misconception. The Team Chat API, at `POST https://api.zoom.us/v2/chat/users/me/messages`, sends plain text or markdown as the authenticated user. For an approval message with buttons, use the Chatbot API at `POST https://api.zoom.us/v2/im/chat/messages`; the message will then appear from your bot. The guide says one application can use both APIs, so your existing user-level messages can stay as they are.